**Making a metric correction last**

Some corrections concern a single chart, while others describe how the team wants a metric counted going forward. Excluding reactivated accounts from signups can be the second kind. For a correction like that, add an explicit request that Claude Tag remember it for the channel. The Claude Tag feature that stores the rule when asked is called channel memory.